**Q: Where in the plugin lookup response do I find the org's installation setting?**

Look at `organization_installation_preference` in the Plugin object returned by Get Plugin (`GET /v1/organizations/plugins/{plugin_id}`), an endpoint of the Plugins API for Claude Enterprise organizations. It comes with a companion boolean, `organization_installation_preference_inherited`, and the object also has a `reach` field. An example response shows these values:

```json
{
  "organization_installation_preference": "auto_install",
  "organization_installation_preference_inherited": true,
  "reach": "contained"
}
```

In that example, the preference is `auto_install`, the inherited flag is `true`, and `reach` is `contained`. All three sit at the top level of the Plugin object. Claude Platform (Claude Console) organizations and organizations with HIPAA readiness enabled can't call this API.